To produce a financial model as a standalone .xlsx file rather than from inside Excel, Claude is told to work in Python with openpyxl, assign formula strings such as `ws["D15"] = "=D14*(1+Assumptions!$B$5)"`, and run `recalc.py` before handing the file over. The tooling differs from the Office JS route used within Excel, but the modeling principles are identical in both. This guidance comes from the 3-statement-model skill in Anthropic's GitHub repository anthropics/financial-services.